**Step 1 of tres-erp-rule-suggestions: connection and org check**

Step 1 of `tres-erp-rule-suggestions`, a skill in the TRES Finance plugin for Claude Code, tells Claude to validate the MCP connection and identify the organization before fetching anything else. It uses this GraphQL query:

```graphql
query { viewer { orgName displayName organizationSettings { calculateCostBasisByInternalAccount costBasisStrategy } } }
```

Claude is instructed to ask the user to reconnect if the MCP is not connected or the org doesn't match. The org name comes from `get_viewer`, so no CLI argument is needed.